An in-house lawyer wants an AI specialist for her department's work but would rather start from something ready-made than build one from prompts. Her company runs on monday.com. The fitting option is Pre-built Agents, available in the monday Agents Store. These turn Claude plugins into specialized teammates on the platform. A legal team can run a legal plugin as an agent inside its own workflows, and finance teams can do the same with theirs. Pre-built Agents are one of four capabilities for using Claude in monday, according to an August 2026 claude.com article; the others are monday Agents, Bring Your Own Agent (BYOA), and the Claude Coding integration.